**Which streamed refusals still need your own handling?**

Whichever Claude SDK you use, plan for one case that always reaches your application: the model has started streaming output, then refuses, and the refusal holds no credit token (the token that the `fallback-credit-2026-07-01` beta can add to a refusal). No fallback model is tried. By contrast, a streamed refusal with a token always triggers a retry. These two outcomes are identical across the Python, Go, PHP, TypeScript, C#, Java, and Ruby versions of the beta client-side refusal fallback middleware.